**Q: Why would section order matter in an AI policy? The rules are the same either way.**

The rules stay identical, but the framing changes. When a nonprofit presents approved use cases first and restrictions second, staff meet the policy as something that enables responsible use of AI. When restrictions come first, it reads as a document that only limits behavior. That is the reasoning in Claude Academy's "Generate an AI policy" use case, which covers drafting such a policy with Claude. In practice, a staff member first hears that AI tools are approved for work such as grant research, donor communications and administrative tasks, and then learns where the limits are. The advice applies specifically to presenting the policy to staff.